Enabling and disabling tools in a Model Context Protocol (MCP) sampling request, where a server asks the client for model output, without breaking context caching could be handled inside the tool choice object, an approach OpenAI had taken. A TypeScript sketch showed an optional array of strings next to `mode`:

```typescript
interface ToolChoice {
  mode?: "auto" | "required";
  allowed_tools?: string[]
}
```

SEP-1577, created 2025-09-30, presented that sketch as follow-up work outside its own scope. The array is the proposed `allowed_tools` field.